**Questions and answers: Harvey's pre-launch evaluation of Claude Opus 4.6**

*What did Harvey do during early access?*
Harvey's research team tested Claude Opus 4.6 in two ways at once. Experienced lawyers tried it on legal tasks, and the team ran it through BigLaw Bench, which is Harvey's benchmark for real-world legal work.

*How did the model score?*
The result was 90.2%, which made Claude Opus 4.6 the first Anthropic model to break 90% on BigLaw Bench. Perfect scores went to 40% of tasks.

*What did the lawyers think?*
One of Harvey's internal lawyers ran a single query and said the output felt "smart and analytical, like it's actually thinking."

*Why use both a benchmark and human reviewers?*
Anthropic's February 9, 2026 article on the early access period says that teams watch two things, a model's benchmark scores and how it feels in practice. Both matter, according to Anthropic, and they don't always tell the same story. In Harvey's case they agreed, and Anthropic called it a strong signal when structured evals and subject matter experts say the same thing.

*Was all early feedback on Claude Opus 4.6 this positive?*
It was not. Anthropic said that some of the feedback from early testers was less than glowing, and that the process depends on teams being as candid about what isn't working as about what is. The company said these honest assessments directly shape the version of the model it ultimately ships.